"The Claude Code guide for startups," published by Anthropic on August 20, 2026, found that self-service data analytics was one of the most common processes Claude accelerated at the startups it interviewed. Clay built an internal analytics agent. Heidi uses Claude Code to categorize customer and clinician feedback alongside usage data, surfacing signals that matter for product insights. ClickHouse and Omni go further and ship products that package this type of AI data analysis, powered by Claude.